**Narrowing what Claude can do through a perimeter**

Two controls bound what Claude can do once a VPC Service Controls perimeter lets it reach a Google API in a project. IAM roles on the calling identity set what can be read or changed, and method restrictions, available only where Google supports them, shrink the perimeter opening to particular methods. The perimeter itself accepts the identity from any network, so it won't turn away a holder of stolen credentials. The opening is the ingress rule for calling a Google API, added for a Claude Tag Google Cloud identity connection.